A computer science student building a quiz app for Zoom has an object holding a question and its answers. He wants to hand it from the app's main client side to its meeting side and is unsure what form the data has to take.

The zoom-apps-sdk skill of the Zoom plugin in Anthropic's knowledge-work-plugins repository states that messages between Zoom App instances are JSON strings, which must be stringified and parsed. The sender wraps its object in `JSON.stringify` and passes the result as `payload` to `zoomSdk.postMessage()`. The receiver listens for `onMessage` and turns `event.payload` back into an object with `JSON.parse`:

```javascript
// Sender
await zoomSdk.postMessage({ payload: JSON.stringify({ type, data }) });

// Receiver
zoomSdk.addEventListener('onMessage', (event) => {
  const message = JSON.parse(event.payload);
  console.log('Received:', message.type, message.data);
});
```

His quiz object would go in `data`, with `type` naming the kind of message.